**I teach, and I read that a Syracuse professor raised exam scores using Claude. What did he change?**

Jeff Rubin of Syracuse University changed the format of his practice exam after a multiple-choice version barely affected scores. Using Claude, he redesigned it so that students receive a term and have to type in a definition. Claude grades each response based on the actual words Rubin said during class, tells the student what they got right, and points out where they could be stronger. Rubin reported that on the real exam afterward, scores were 12 points higher than they had ever been in a course he has taught for a long time. His conclusion: "The problem wasn't the tool. It was how I was using it."